# Key Allocation Worksheet for Plugins API Workloads

A Claude Enterprise organization with several automations can decide what each one's Enterprise Admin API key needs by looking at the HTTP methods it calls. In the Plugins API, `GET` endpoints accept the `read:plugins` scope, while `POST` and `DELETE` endpoints accept `write:plugins`. A key holds one of these scopes or both.

The worksheet below uses the plugin versions resource as its example.

| Workload | Call | Scope to request |
| --- | --- | --- |
| Changelog page | `GET /v1/organizations/plugins/{plugin_id}/versions` (version history) | `read:plugins` |
| Chat bot that describes a release | `GET /v1/organizations/plugins/{plugin_id}/versions/{version}` | `read:plugins` |
| Reviewer's download tool | `GET /v1/organizations/plugins/{plugin_id}/versions/{version}/content` (the version's files) | `read:plugins` |
| Build job | `POST /v1/organizations/plugins/{plugin_id}/versions` (upload a new version) | `write:plugins` |
| Build job that also reads history | Both `GET` and `POST` on `.../versions` | Both scopes |

Versions account for four of the API's 18 endpoints. Repeat the exercise for the other four resources. Plugins, installation settings and shares live alongside versions under `/v1/organizations/plugins`, and plugin marketplaces live under `/v1/organizations/plugin_marketplaces`.

The method rule has exceptions on the permissive side. Some endpoints accept additional scopes, and two other scopes also allow reads. Marketplace validation is a `POST`, yet `read:plugins` grants it.

Take the finished worksheet to the organization's primary owner, who creates keys in claude.ai on the **API** page under **Organization settings**. Each key is the organization's property and remains valid after the person who created it departs. Keys must not be shared or committed to source control.